Claude Cowork can compare options described across several documents, as Anthropic's Claude Cowork product guide shows with vendor proposal PDFs. It produces an .xlsx spreadsheet with one row per option and one column per criterion, together with a written rationale. The guide says that where a proposal was silent on a criterion, Claude Cowork will note the gap rather than guess.